**Which field tells me the event type?**

*Beginner here. After unwrapping a Claude Managed Agents webhook in Python, how do I decide whether to wake my self-hosted worker, and what do I send back?*

Check `event.data.type`. Only `"session.status_run_started"` should start work; any other value gets `{"status": "ignored"}`. On a match, schedule `drain()`, your coroutine that empties the environment's work queue, as a background task and return `{"status": "accepted"}` without waiting for it:

```python
async def handle(raw: bytes, headers: dict[str, str]) -> dict:
    event = client.beta.webhooks.unwrap(raw.decode(), headers=headers)
    if event.data.type != "session.status_run_started":
        return {"status": "ignored"}
    asyncio.create_task(drain())
    return {"status": "accepted"}
```

If your web framework might garbage-collect the task, keep a reference to the object that `asyncio.create_task` returns.